A product manager at a recipe website, Helen, asks her developer why wording matters so much and why instructions tuned for one vendor's model would need reworking for another. She doubts that a dedicated tool for this is worth anyone's attention.

Anthropic gave its reasoning when it introduced the prompt improver in the Anthropic Console on October 14, 2024. According to Anthropic, prompt quality plays a significant role in how successful a model's responses are for a given task. The difficulty is that prompting best practices take time to implement and often vary across model providers. The prompt improver responds by having Claude automatically refine an existing prompt with advanced prompt engineering techniques, which Anthropic calls ideal both for hand-written prompts and for prompts first written for other AI models.